**`value` in a WorkspaceRateLimitValue**

`value` is the number that a workspace has for one limiter type in the Claude API's List Workspace Rate Limits response. When `source.type` is `workspace`, `value` is the workspace-level override. Otherwise it is the organization's value, and it then equals `org_limit`, the organization-level figure reported in the same WorkspaceRateLimitValue object. The sample shows the inherited case with illustrative numbers.

```json
{
  "org_limit": 50,
  "source": {"type": "organization"},
  "type": "requests_per_minute",
  "value": 50
}
```